**Q: I have to stay on one specific model, so falling back to another isn't an option. What else can I change in my architecture to cope with Claude API 529s?**

Two options leave your model choice alone. The first is to spread requests over time, so that work such as tagging a backlog of support tickets goes out gradually and not in a single burst. The second is request queuing: place calls in a queue and let your application send them from there.

Both are additions to retrying with exponential backoff, which remains the first fix for a 529 (`overloaded_error`). The error means high API demand or service capacity reached, and it is temporary. If you use an Anthropic SDK, 5xx errors are already retried automatically, with `max_retries=2` as the default.